The event stream of a self-hosted Claude Managed Agents session (beta) reports the agent's memory reads and writes as ordinary tool events. Other memory features carry over from cloud sessions unchanged as well. Memory versions work the same way, redaction works the same way, and you can view or edit memories in the Claude Console just as you would for a session on a cloud environment.